Grant writers at a conservation nonprofit notice four things after their assistant moves from Claude Opus 5.5 to Claude Opus 5.6. Drafts are tighter. Funder research covers more material. Searches sometimes begin before any outline appears. And a proposal timeline looks far too short for their staff of three.

Each matches a known shift. Compared with Claude Opus 5.5, Claude Opus 5.6 writes more concisely, can read more on research tasks, and can start calling tools before it states a plan. Its time estimates usually assume that it does the work itself.

Prompts can steer these behaviors, and the guide Prompting Claude Opus 5.6 covers how. For the timeline, say in the prompt that people will do the work:

```text
Our three staff members will write and review this proposal by hand. Estimate the time for them.
```